**Q: Middleware in an anthropic-sdk-typescript PR casts `ctx.options.body` with no runtime check. That's a finding, isn't it?**

It isn't. The repository-specific rules in REVIEW.md, the review instructions for anthropic-sdk-typescript, put this on the list of things not to report: a plain cast of a middleware's `ctx.options.body` to its generated type, with no runtime check.

The general part of REVIEW.md has a further item to leave out of a review. Reviewers are told not to report what an application can do to its own process, credentials or telemetry.